**Q: Do I need to start my custom tool's MCP server in a separate terminal before running my Claude Agent SDK script?**

No separate process is needed, because a server made with `createSdkMcpServer` (TypeScript) or `create_sdk_mcp_server` (Python) runs in-process inside your application. Put the tool definition, the server definition and the `query` call together in one file, such as `weather.ts` or `weather.py`, and run that file from your terminal.

For TypeScript:

```bash
npx tsx weather.ts
```

For Python with uv:

```bash
uv run weather.py
```

For Python with pip, first activate the virtual environment where you installed the SDK, then run:

```bash
python weather.py
```